A `max_tokens` of 128,000, the maximum Claude API cap on one response, cut off no attempts on Anthropic's internal repository-task benchmark. Claude Fable 5.2 solved 78.2% at $24.52 USD per solved task, whereas 2% of its attempts had been cut off at 64,000. Claude Opus 5.5 solved 68.9% at $5.94 USD, below its 75.6% at 64,000. That model had no cut-offs at 64,000 either, so the cap does not explain the gap. Each result is one run at list prices and default Messages API effort.